How can the builder of a genealogy research agent confirm that the consulting model is really reusing its earlier context? On the first consultation the reuse counter reads zero, which looks like a bug.

Zero is expected there. With the Claude Messages API's advisor tool (beta, header `advisor-tool-2026-03-01`), the executor model consults an advisor model, and `caching` on the tool definition, such as `{"type": "ephemeral", "ttl": "5m"}`, caches the advisor's transcript.

The advisor's prompt on each call is the previous call's prompt with one more segment appended, so the prefix stays stable. Every advisor call writes a cache entry. The following call reads up to that point and pays only for the delta.

To verify it, look through `usage.iterations` for entries with `type: "advisor_message"`. Their `cache_read_input_tokens` value turns non-zero on the second and later advisor iterations of the conversation.